A VS Code user deciding how to run Claude Code has a clear recommendation to follow. The preferred setup puts a chat panel beside the open files and lets you review Claude's plans and edits in the editor. That recommended option is the Claude Code extension for VS Code, which Anthropic submits to the Visual Studio Marketplace for publication.